The corporate-legal plugin from Anthropic's claude-for-legal repository describes itself in an orientation message that its `cold-start-interview` skill shows after the user picks quick or full setup. According to that message, the plugin maintains a practice profile (materiality thresholds, consent style, board format), per-deal folders with diligence grids, closing checklists, disclosure schedules and a compliance calendar. It says the setup interview writes what it learns into a plain-text file that the plugin's skills read every time, and that every answer can be changed later.